A mobile developer fixes bugs by pasting snippets into a chat assistant, copying the suggested patch back into her editor, running the tests herself and pasting the errors in again. Her editor's inline suggestions finish single lines but cannot carry a whole job.

Claude Code fits this better because it is an AI coding agent, not autocomplete and not a chat window. It reads her actual codebase and works through real tasks end-to-end, including debugging, refactors, tests and PRs (pull requests). It edits files and runs her commands itself, and it asks permission before anything risky. She can open it in the Code tab of Claude Desktop or run `claude` in her repository from the terminal, then describe the whole task, for example: "The test in [file] is flaky — figure out why and fix it," with her real filename in place.